**Second round of tool results sent, and the `code_execution` call still has no result block. Is it stuck? Should I add a message telling it to finish?**

It may simply be mid-run. With programmatic tool calling on the Claude API, code in the `code_execution` tool calls your tools and pauses for each answer. The `code_execution` call's own result block arrives only when that code completes, and getting there can take more than one round of tool results. Keep answering the client `tool_use` blocks, and pass back the `id` from the response's `container` field.

Skip the nudge. Text or any other content placed after the `tool_result` blocks fails with a 400 `invalid_request_error` whose message includes `only tool_result blocks are allowed`.